Cleaning up an agent prompt for Claude Sonnet 5 can start with any rule that makes the model report status on a schedule, like a summary after every 3 tool calls. Try deleting the rule and reading the trace of a long run. If the messages that appear are the wrong length or cover the wrong material, add an explicit description of the ideal message along with examples. The deletion is worth trying because Claude Sonnet 5 gives regular, higher-quality user-facing progress updates throughout long agentic traces.